A pharmacologist tests each new AI model on a set of his own tasks and logs the scores in a spreadsheet. The numbers go up, yet his daily routine has not changed once.

Lesson 39 of the Claude Academy course AI Fluency for Scientists (beta) is aimed at this. Titled "Decide what each score would change" and taking 3 minutes, it teaches that a benchmark result is only useful if it changes what you do. The method is to decide in advance what a better result would change and write that down as one rule. When a new model comes out, he reruns the benchmark and lets the rule tell him what to do. The lesson adds a limit: any check that protects patients or that a regulator requires is kept.